Lucia is writing a shell check for her open-source project's Claude Code slash commands. She needs to pull out only the settings at the top of each file, and some of her files have no settings at all.

The example `validate-frontmatter.sh` in the command-development skill's `testing-strategies.md` (plugin-dev plugin, Anthropic's claude-plugins-official repository) handles both cases:

```bash
FRONTMATTER=$(sed -n '/^---$/,/^---$/p' "$COMMAND_FILE" | sed '1d;$d')

if [ -z "$FRONTMATTER" ]; then
  echo "No frontmatter to validate"
  exit 0
fi
```

Frontmatter is the YAML block between two `---` lines. The first `sed` prints the range from one `---` line to the next, and the second deletes the first and last lines, leaving the fields. When the result is empty, the script prints "No frontmatter to validate" and exits with status 0. Lucia's plain Markdown commands therefore pass, which fits frontmatter being optional in a command file.